**Q: Am I right that in the litigation-legal plugin a routine payment demand goes through the same steps as a cease-and-desist letter?**

A: Yes. The Litigation Counsel plugin (`litigation-legal`) in Anthropic's claude-for-legal repository gives every demand letter the same workflow shape: intake → draft → send → checklist. That holds for payment demands, breach/cure notices, cease-and-desist letters, employment separation demands and preservation demands alike, and it holds regardless of whether the letter later becomes a tracked matter.

Two commands produce the files. `/litigation-legal:demand-intake [title]` writes `intake.md`, and `/litigation-legal:demand-draft [slug]` drafts the letter as a `.docx` and writes `checklist.md`, the post-send checklist.